A `TypeError` at client construction after moving to v1 of `@anthropic-ai/sdk`, the Claude API TypeScript SDK, can reveal that a credentials object was never in use. Under v0, `new Anthropic({ apiKey, credentials })` authenticated with the API key and disregarded the second option. Version 1 allows at most one credential, so code that means to use the object passes only `credentials`:

```typescript
const client = new Anthropic({ credentials });
```